Each time Claude produces a chart for his research slides, a doctoral student adds "-claude" to the filename so he can later tell which images passed through it. Claude already records this inside supported files. When Claude generates a supported file type such as a PNG or JPEG, it attaches signed provenance metadata called a Content Credential. The metadata follows the open standard of the Coalition for Content Provenance and Authenticity (C2PA), which is used across the industry to record information about content provenance. If the signed metadata label is present, it signals that the file was processed by Claude. The student should keep the original files, because format conversion, re-saving, or taking a screenshot can strip the metadata.